**Report timing for project tags**

Project tags, managed through the Claude Admin API as a beta feature, do not always appear in reports right after a change. An update can need some hours to get there. In that interval, usage that happened after the change may be shown under the tag's previous value, or under no value at all. Reports usually fix this within 1 or 2 days.